**Where each habit costs the most**

An event planner uses AI for two very different jobs. In the quiet season she asks it to critique her pitch decks, and on event days she fires off quick questions from backstage with minutes to spare. She wanted to know what to watch for in each.

Claude Academy's course on AI capabilities and limitations points to a different training fingerprint for each job. Sycophancy, where the model validates the user's view instead of pushing back, is most likely to cost her wherever she hopes for honest feedback, which describes the pitch reviews. Verbosity, the default toward long answers, is most likely to cost her wherever she needs concision under time pressure, which describes backstage. The course's tests use a prompt for each: an explicit invitation to disagree, and the instruction "Answer in one sentence."